Two neighbors are planning a vegetable garden, and one of them worked out the whole planting schedule in a conversation with Claude on the Free plan. He has been taking screenshots of the exchange and texting them over, six at a time. He also wonders whether he could take back access once the season is over.

Claude's chat sharing fits better than screenshots. Consumer users of Claude can share a chat, and they can also unshare it, which reverses the sharing. Both actions are covered in one article, "Share and unshare chats," in the Anthropic Privacy Center. He can find it by going to privacy.claude.com and opening the Consumers collection, which serves people on the Claude Free, Pro and Max plans.